The choose-zoom-approach skill, part of the partner-built Zoom plugin for Claude, assigns three Zoom SDKs to three different problem types. The Meeting SDK (`meeting-sdk`) is its primary surface for embedding Zoom meetings into an app. The Video SDK (`video-sdk`) covers building a fully custom video experience. The Zoom Apps SDK (`zoom-apps-sdk`) is named for building inside the Zoom client.